**`BetaToolRunnerParams` wraps `BetaMessageNewParams` in Go**

`anthropic.BetaToolRunnerParams` is the second argument to `client.Beta.Messages.NewToolRunner`, which creates the Go SDK's beta tool runner for executing Claude's tool calls. It nests a `BetaMessageNewParams` value that carries `Model`, `MaxTokens` and `Messages`. The first argument is the `[]anthropic.BetaTool` slice of tools you defined. `RunToCompletion(ctx)` then returns the final message together with an error.

```go
client := anthropic.NewClient()
ctx := context.Background()
runner := client.Beta.Messages.NewToolRunner(
	[]anthropic.BetaTool{getWeather, calculateSum},
	anthropic.BetaToolRunnerParams{
		BetaMessageNewParams: anthropic.BetaMessageNewParams{
			Model:     anthropic.ModelClaudeOpus5_6,
			MaxTokens: 1024,
			Messages: []anthropic.BetaMessageParam{
				anthropic.NewBetaUserMessage(anthropic.NewBetaTextBlock("What's 15 + 27?")),
			},
		},
	},
)
finalMessage, err := runner.RunToCompletion(ctx)
```